**`context-1m-2025-08-07` in the Anthropic Java SDK**

`context-1m-2025-08-07` is a beta identifier that was added to the Anthropic Java SDK in version 2.5.0, released on 2025-08-12. It was the only feature listed for that version and appeared under the betas scope. The release fell between 2.4.0 (2025-08-08) and 2.6.0 (2025-09-02).